To inspect how individual eval cases went after `/claude-api hillclimb` has finished tuning a Claude-powered app, a user needs either transcripts or trace files. Which of the two is available depends on the report builder: full provides transcripts, and lite provides trace files. In both cases the place to look is `report.html`, which receives a final regeneration at the close of the run.